Priya, a freelance developer, asks Claude to create the agent and environment for a sample project, expecting the usual command that applies a whole directory.

For the `openshell-policy/` demo in Anthropic's `claude-quickstarts` repository, the self-hosted sandbox demos' CLAUDE.md runbook gives Claude a different command, run from `openshell-policy/`:

```
make apply ANT_FLAGS=--yes
```

This target names only `agents` and `environments`, because a plain `ant apply .` would take the skill files under `sandbox/` for skill resources. The `--yes` flag is there because Claude has no terminal for the CLI's prompt. The target then maps the worker environment to the demo's `hello` profile. The environment key is Priya's step: she mints it in the Console and puts it in `openshell-policy/.env`. The runbook tells Claude never to echo that key.